**Launching the Claude Cookbook agent with `Sandbox.create` and `runCommand`**

Two awaited calls are enough to serve the Claude Cookbook's Python research agent, built on the Claude Agent SDK, at a URL. The first creates a sandbox from the `research-agent` image defined by `hosting/Dockerfile` and lists port 8000. The second starts `./hosting/entrypoint.sh` with the argument `serve` and `detached: true`. Add storage at `/data` to retain conversations. Both calls come from `@vercel/sandbox`, the package for Vercel Sandbox:

```javascript
import { Sandbox } from "@vercel/sandbox";
const sbx = await Sandbox.create({ image: "research-agent", ports: [8000] });
await sbx.runCommand({ cmd: "./hosting/entrypoint.sh", args: ["serve"], detached: true });
```